The vault URI and tenant ID are two values to copy early when you configure Claude's customer-managed encryption keys (CMEK) with Azure Key Vault. One command prints both, as `uri` and `tenantId`, along with the vault settings that need verifying before you create a key. It works in Cloud Shell and in the Azure CLI, and it comes first in the Azure part of the setup. That command is `az keyvault show`:

```bash
az keyvault show --name <your-vault-name> \
  --query "{sku:properties.sku.name, rbac:properties.enableRbacAuthorization, purge:properties.enablePurgeProtection, pub:properties.publicNetworkAccess, net:properties.networkAcls.defaultAction, ipRules:properties.networkAcls.ipRules, uri:properties.vaultUri, tenantId:properties.tenantId}"
```